**Worked example: hiring a law firm with the Lumnia plugin for Claude**

Suppose a small business owner needs outside legal help and has added Lumnia, a plugin from the Claude marketplace. The stages below follow what the plugin's listing describes.

1. **Asking for help.** The owner says in Claude that she wants outside legal help. This is one of the two situations that the plugin's lumnia-requests component is meant for. The other is a user asking about their Lumnia requests, also known as RFPs (requests for proposals).

2. **Preparing the request.** She drafts a request for law firms, answers Lumnia's questions, reviews and edits the text, and approves it. Each of these tasks is named in the description of lumnia-requests.

3. **Choosing firms.** Still in Claude, she builds a shortlist of law firms.

4. **Sending invitations.** Here she has a choice. The invitations can go through Lumnia, or they can go through her connected mail tool, such as Outlook. The mail option depends on her approval.

5. **Weighing proposals.** She compares the law firms' proposals in Claude.

6. **Confirming.** Once she has settled on a firm, she confirms the engagement in Lumnia.

Approval appears twice in this example, and the two cases are separate. In stage 2 the owner approves the request itself. In stage 4 she approves sending invitations through her connected mail tool, if she picks that route over Lumnia.